The Spark plugin for Claude covers calendars in two ways. For checking schedules, Claude can look up calendar events and find mutual availability with teammates. For managing the calendar, Claude can create, update, delete and RSVP to events, and invite or remove attendees. That second group of actions requires send access, a permission that is available only where the user has enabled it in Spark.